**Q: `remoteFileDownloads` set to `all` in Claude Desktop. Are scripts included?**

They are, as of v19.28495.1. That Claude Desktop release, dated 2026-12-15, changed the managed setting `remoteFileDownloads` so that the value `all` also covers script files such as `.js`, `.ps1`, and `.bat`. Those three extensions were given as examples of script files, not as a complete list. If you chose `all` before that release, the same value now takes in more file types, so review whether it still fits. The release also moved `remoteFileDownloads` out of beta and left its default unchanged.